Requests from a sailing club's newsletter drafter worked all season on Claude Opus 5. The developer changes the model to `claude-fable-5-2`, and the Claude API answers with a 400 `invalid_request_error`, even though nothing else in the request has changed.

The account's retention setting is the place to look. Claude Fable 5.2 requires 30-day data retention, and the Claude API rejects requests from an organization or workspace that lacks it. The club's organization is on a legacy zero data retention (Legacy ZDR) arrangement. Claude Opus 5 is available under Legacy ZDR, but Claude Fable 5.2 is not, unless Anthropic expressly authorizes it.

There are two ways forward. The developer can enable 30-day retention for the workspace that sends these requests, or confirm eligibility with the Anthropic account team. This check belongs ahead of every other migration step.